Defaults and guesses are allowed into a quote's hours as long as they are marked. A plant value tagged `Basis: assumed` in the machine-class or cutting-data table gets used, and each operation it touches is labelled assumed, since it is the plant's number recorded as a guess. Likewise, a plant that never wrote a `Variance flag threshold: <percent>` line in its machining data section gets 15%, printed as "15% — default threshold, not plant-set" wherever a flag relies on it. Both rules come from the `quote-build` skill in Anthropic's Claude for Manufacturing plugin.